Where should the login for a booking system live? A developer at a chain of dental clinics, building a rescheduling agent on self-hosted Claude Managed Agents, has been keeping tokens in a text file. The agent uses the booking system through a Model Context Protocol (MCP) server, which provides tools for other systems.

Vaults are the Claude Managed Agents feature that stores the credentials MCP servers require. This one uses OAuth, so its tokens go in an `mcp_oauth` vault credential. The self-hosted server refuses that credential unless it has an encryption key or a secret manager; the Kubernetes and Docker Compose installs set the key. The token endpoint's exact hostname also belongs on the allowlist in the settings file:

```yaml
mcp:
  allowed_hostnames:
    - booking-mcp.example.com
    - auth.example.com
```

Without that entry, the server can't refresh the access token, and the agent loses access once it expires.